**Test setup** can be rerun after you fix a problem with customer-owned Amazon S3 storage for Enterprise Frontier Safeguards (beta). With the **Connect storage** dialog still open in the Claude Console, the button is **Test again**. With the dialog closed, go to **Storage destinations**, click **Finish setup**, and then click **Test setup**. Tell your Anthropic account team about a test that keeps failing after the fix.